**Q: Cleaning up firewall rules. Our linter flags `160.79.104.0/23` as redundant because `160.79.104.0/21` contains it. Both are Anthropic entries. Safe to delete the smaller one?**

Look at the direction of each rule first, because they most likely do different jobs. `160.79.104.0/21` is one of Anthropic's outbound ranges: Anthropic sends requests to your systems from it, so it belongs in a rule for traffic entering your network. `160.79.104.0/23` is one of Anthropic's inbound ranges: your network connects to it to reach the Claude API, Claude Console and claude.ai, so it belongs in a rule for traffic leaving your network.

The overlap between the two is intended. A rule written for one direction doesn't cover the other, so a firewall that restricts both directions needs both rules.